**Q: `info` or `debug` for Anthropic Python SDK logs? I only need to confirm that calls are going out.**

Use `info`. The SDK logs through Python's standard library `logging` module, and you enable it with the `ANTHROPIC_LOG` environment variable. At `info`, it writes one line for each request, which is enough to confirm traffic to the Claude API.

```bash
export ANTHROPIC_LOG=info
```

The other level, set with `export ANTHROPIC_LOG=debug`, also logs request bodies. That means your prompts show up in the log output. Debug logs can include credentials as well, so keep them private whenever you turn that level on.